A secret pasted into a Terraform configuration can travel further than the `.tf` file it was typed into. With the Anthropic Terraform provider, values written in one particular place also show up in plan files, so a Claude API key or token placed there would be stored in them. That place is the provider block, and keys and tokens don't belong in it.